The feature called sign-up from your connector presents a dialog box in Claude, offering **Continue with Claude**, to people who add your connector. A listing starts with it off. It stays off until you ask Anthropic to turn it on, and Anthropic reviews the connector before doing so. The feature belongs to Signing in with Claude, a Beta Service, which is prerelease software. Endpoints, parameters and behavior can change during the beta, and it might not be suitable for production use.